Creating or exporting HTML without an account is possible with one email template plugin in the Claude marketplace, by its listing's own description. That same description counts 13 skills in the plugin, spread across template design, accessibility, QA and export. The plugin in question is Email Template Design – Automations.app, a tool for building responsive HTML email templates that can be reused.